# Briefing for owners: what payroll-prep leaves alone and what it reports

Anthropic's Small Business plugin has a skill named payroll-prep that gathers timesheet hours before a payroll run. The plugin states that it does not provide financial, tax, legal or HR advice, and that the owner should review all outputs, with a qualified professional where appropriate. This briefing covers two limits on how Claude handles hours under the skill, and the report that comes out of intake.

**Hours are rounded only on your policy.** The skill applies whatever rounding policy the owner has stated. An owner who has none gets no rounding of any kind, because the instruction for that case is to leave the hours unrounded.

**Overlaps are flagged.** When one employee has entries whose times overlap, the skill forbids Claude from merging them automatically. The entries are flagged instead.

**The intake report is short and specific.** The skill's timesheet intake reference closes by walking through a week at a sample company, Okonkwo Mechanical, and showing what gets reported. The report has these parts:

- **Headcount:** how many people are in the run, which was 5 in the example.
- **Readable hours:** the total that could be read from the timesheet, 214 in the example.
- **Shifts with no clock-out:** each identified by person and day, as in "Marcus, Thursday."
- **Mid-period new hires:** anyone whose hours need confirming, with a start date, as in "Dee, started 3/12."

For a new hire who joins partway through a pay period, the skill's roster check asks Claude to confirm the start date and to confirm that hours before it are excluded.